**Creating, fetching and listing tunnels from Go**

Three common tunnel tasks map to three beta calls in anthropic-sdk-go. Adding a tunnel is a POST to /v1/tunnels, done by `client.Beta.Tunnels.New`. Reading one tunnel by ID is a GET on /v1/tunnels/{tunnel_id}, done by `client.Beta.Tunnels.Get`. Enumerating tunnels is a GET on /v1/tunnels, done by `client.Beta.Tunnels.List`. A single tunnel arrives as `*anthropic.BetaTunnel`, and the listing arrives wrapped in a `pagination.PageCursor`.

```go
client.Beta.Tunnels.New(ctx context.Context, params anthropic.BetaTunnelNewParams) (*anthropic.BetaTunnel, error)
client.Beta.Tunnels.Get(ctx context.Context, tunnelID string, query anthropic.BetaTunnelGetParams) (*anthropic.BetaTunnel, error)
client.Beta.Tunnels.List(ctx context.Context, params anthropic.BetaTunnelListParams) (*pagination.PageCursor[anthropic.BetaTunnel], error)
```